**A job queue sorted by the wrong clock**

An architecture firm's assistant, built on Claude Opus 5.6, has scripts that request floor plan area calculations. The backend queues each request and schedules it to finish just before the time printed on the paused API response. Results still show up after the script has stopped listening.

The assistant uses programmatic tool calling on Claude Platform: Claude's code runs in a code execution container (`code_execution_20260120` or later), and the response pauses while the application supplies a tool result. The paused response includes an `expires_at` timestamp, but that moment falls after the tool call times out. It is not the reply deadline. Claude's code stops waiting for a result after about 4 minutes.

The backend should stop deriving its schedule from `expires_at` and send each calculation back as soon as it can, inside that window of about 4 minutes.